**Worked Example: One Question Through a RAG Pipeline With Claude**

A bicycle retailer builds a support assistant on the Claude API. A customer types, "Which tire sizes fit the frame you released this spring?" The retailer keeps current specification sheets in its own knowledge base and uses retrieval augmented generation (RAG), a technique that joins information retrieval to text generation.

1. **Retrieve.** At runtime, the customer's question drives a search of the knowledge base, which returns the specification sheet for the new frame.
2. **Pass along.** The sheet goes to Claude together with the original question. Both sit in the context window, the span of text that a language model can look back on and reference while it generates. This window is a kind of working memory, separate from the large corpus on which the model was trained.
3. **Generate.** The retrieved sheet guides the answer.

Who performs the first step is a design choice. In RAG the model does not necessarily fetch the data itself, so the retailer's application can run the search before calling Claude. Alternatively, the model can do the retrieving through tool use, with a retrieval function supplied as the tool.

This question is a good fit for RAG because it needs recent, domain-specific information, and the retailer may want the answer to cite the sheet it came from. Drawing on material outside the training data reduces reliance on memorized facts, makes the reply more factually accurate and ties it to evidence.